Omar, a sales engineer, linked only Slack when he first opened his company's "Ask" project in Claude. Now he wants answers from shared documents as well, and for one task he would like Slack chatter left out.

Claude enterprise search, on Team and Enterprise plans, allows both adjustments after initial setup. To add connectors, the links between Claude and work apps, Omar clicks "Connect" in the project's Instructions section and allows access to the tools and connectors shown in the modal. To switch individual ones on or off, he opens the search project, clicks "Search and tools" in the lower left, and enables or disables specific connectors. Those changes apply to new conversations in the project, so after turning Slack off he should start a fresh conversation for his task.